**Account-level inbound block rules in Zoom Phone**

Updating one of an account's inbound block rules in Zoom Phone takes a PATCH with the rule's ID, an operation named `UpdateAccountLevelInboundBlockRule`:

```
PATCH /phone/inbound_blocked/rules/{blockedRuleId}
```

Listing, adding and deleting account rules use no ID in the path. The Zoom plugin's Phone API reference in anthropics/knowledge-work-plugins names them `ListAccountLevelInboundBlockRules` (GET), `AddAccountLevelInboundBlockRules` (POST) and `DeleteAccountLevelInboundBlockRules` (DELETE), all on `/phone/inbound_blocked/rules`.